At a marketing agency, a developer building a review queue wants to route cloud conversations to different reviewers: work begun from a phone or browser to one, Slack work to another, and project threads to a third. His current rule looks for keywords in the text.

The Compliance API remote session endpoints (`/v1/compliance/apps/sessions/remote`), for Claude Enterprise organizations, label the product in `product_surface`, which makes a better routing key.

`cowork_remote` marks Cowork sessions running in Anthropic-managed cloud environments. It includes sessions started on claude.ai web or mobile, plus cloud runs of Cowork scheduled tasks. `claude_tag` marks Claude Tag sessions started in Slack. `claude_projects` marks sessions in the new projects experience, meaning a project's conversation and its threads.

He maps one reviewer to each value. Cowork coverage is stable; Claude Tag and the new projects experience are covered in beta.